**I listed `skill://pdf-processing/templates` on an MCP server and got a `regional` entry but none of the files inside it. I thought I'd get the whole tree?**

That result is correct. In SEP-2640, the MCP Skills Extension (Final, created 2026-04-23), `resources/directory/read` is not recursive. It returns every direct child of the directory you named and nothing deeper. Files come with their ordinary resource metadata, and subdirectories come marked as directories:

```json
{
  "uri": "skill://pdf-processing/templates/regional",
  "name": "regional",
  "mimeType": "inode/directory"
}
```

To go down a level, call the method again with `skill://pdf-processing/templates/regional` as the `uri`. If a directory has no children, you receive an empty `resources` array. The method is available only on servers that declare `directoryRead: true`.